**Invalidating refresh tokens that Claude Code stored**

Refresh tokens saved by Claude Code's browser sign-in aren't revoked when an administrator turns off **Allow Claude Code to sign in with the browser instead of the Entra broker**. Making them unusable has side effects to plan for: developers lose their other Microsoft sign-ins, and Claude Desktop prompts them for a new sign-in. The action is to revoke the developers' sessions in Entra.